# Field mapping reference: `coordinator` to `multiagent_20261001`

In Claude Managed Agents (beta), the older `coordinator` block has one `agents` list. The `multiagent_20261001` block splits that list into separate members. The mapping applies outside Amazon Bedrock, which accepts only `coordinator`.

| In the old block | In the new block |
|---|---|
| `"type": "coordinator"` | `"type": "multiagent_20261001"` |
| Agent entries in `agents` | `subagents.predefined_agents`, in the same entry forms |
| An advisor entry in `agents` | `advisor: {"type": "enabled", "model": ...}` |
| Delegation to listed agents only | `subagents.inline_agents: {"type": "disabled"}` |
| No workflow runs | `workflows` enabled, or disabled if workflows were declined or cost must stay low |

All members travel in one `agents.update()`. The new block overwrites the old one completely, and anything missing from it gets its default value.

**A team with workers and an advisor, workflows on (Python):**

```python
workers = ["agent_abc123", {"type": "agent", "id": auditor.id, "version": 4}]

system = "You lead dependency upgrades. When many packages need the same upgrade, start a workflow run."
multiagent = {
    "type": "multiagent_20261001",
    "subagents": {"type": "enabled", "predefined_agents": workers,
                  "inline_agents": {"type": "disabled"}},
    "workflows": {"type": "enabled", "predefined_agents": workers,
                  "inline_agents": {"type": "disabled"}},
    "advisor": {"type": "enabled", "model": ADVISOR_MODEL},
}
```

The worker list appears twice because workflow runs, the background programs that run many agents in phases, have their own list and their own `inline_agents` switch. The `system` value goes in that same update, because its second sentence tells the agent when to start a run.

**Exception: the advisor was the sole entry.** Such an agent handles its tasks itself. Keep `advisor` enabled and set both `subagents` and `workflows` to `{"type": "disabled"}`.